A reviewer at a Claude Enterprise organization who needs on-machine sessions begun since a particular day sends a start timestamp, a page size, a Compliance Access Key in `x-api-key`, and an `anthropic-version` header:

```bash
curl --fail-with-body -sS -G \
  "https://api.anthropic.com/v1/compliance/apps/sessions/local" \
  -H "x-api-key: $ANTHROPIC_COMPLIANCE_ACCESS_KEY" \
  -H "anthropic-version: 2026-10-21" \
  --data-urlencode "created_at.gte=2026-07-01T00:00:00Z" \
  --data-urlencode "limit=100"
```

The URL-encoded `created_at.gte` sets the starting date, and the endpoint being called through cURL is the Compliance API's local session list.